**Q: Auto mode in Claude Code keeps blocking ordinary work against our company's repos and buckets. Can I see what rules it follows, and how do we fix the blocks?**

To see the rules, run this command:

```bash
claude auto-mode defaults
```

It prints the rule lists built into Claude Code as JSON. These are the defaults for auto mode, the permission mode in which a classifier model reviews actions instead of you.

For the blocks on routine work, an administrator can add your trusted repos, buckets, and services through the `autoMode.environment` setting. Sending data to listed domains, buckets, and services is then allowed by default, though that allowance doesn't extend to destructive or credential operations on them.